A Spanish tutor wants her students to practice ordering food with a partner that responds to whatever they write. Her fixed worksheets can't react, and she doesn't write code.

An artifact that uses Claude fits. Artifacts are things Claude makes that open beside the conversation and can be shared, and they can call Claude directly, which turns them into small apps. People using one can ask questions, generate content, get coaching, play games, and solve problems, with Claude adapting to what they enter. She describes the café role-play she wants, Claude writes the code, and the app runs on Anthropic's infrastructure. Each student signs in with a Claude account and interacts with their own instance. Artifacts are available on Free, Pro, Max, Ultra, Team, and Enterprise plans and require Cloud code execution and file creation to be turned on in the Capabilities settings.